**`pause_turn` and a refused resuming request**

`pause_turn` is the pause that leaves an extra option open when a resuming request is refused. On the Claude API, with server-side fallback and Resumable Messages (beta), a request that resumes a paused turn doesn't fall back. The standard response to its refusal is to start the turn again. If the turn had paused at `pause_turn`, a retry on another model might be possible instead, and `stop_details.resumption` shows whether it is.